**Letting a Linux build find the Zoom Video SDK API header**

When a Linux build cannot locate the Zoom Video SDK header `zoom_video_sdk_api.h`, the CMake file should list both `${CMAKE_SOURCE_DIR}/include` and `${CMAKE_SOURCE_DIR}/include/zoom_video_sdk` as include directories:

```cmake
include_directories(
    ${CMAKE_SOURCE_DIR}/include
    ${CMAKE_SOURCE_DIR}/include/zoom_video_sdk
)
```

That advice comes from "Common Build Errors", the Video SDK for Linux troubleshooting guide in the partner-built Zoom plugin for Claude. The guide attaches it to the message "zoom_video_sdk_api.h: No such file or directory".